**Model-generated HTML in the claude-api skill's eval report: is it dumped straight into the page? And what about PDFs and JSON?**

In the skill's full eval viewer (`build-report.mjs`), an `html` attachment isn't mixed into the report's own markup; it appears in a sandboxed, scrollable iframe. The display depends on the attachment's `kind`:

| `kind` | Display |
|---|---|
| `html` | sandboxed scrollable iframe |
| `pdf` | the browser's native viewer |
| `image`, `svg` | drawn inline |
| `json`, `text` | inside a `<pre>` |

Each attachment has a Hide/Show toggle, so you can collapse a long one while reading a transcript. Anything else, such as a docx or pptx `file`, becomes a download chip. The lite report (`build-report-lite.mjs`) does none of this rendering and links the trace file instead.